**Q: Prisma plugin for Claude Code: local MCP server or hosted?**

Both. The Prisma plugin configures two MCP servers, which are the services that Claude Code connects to for Prisma's Postgres database functions. The first is a local server, started with this command:

```
npx prisma mcp
```

The second is a remote hosted server at mcp.prisma.io. According to the plugin's listing in the Claude plugin marketplace, having the two servers gives flexibility for local development and for cloud workflows. Because the plugin sets up the local server and the remote one together, installing it does not mean picking only one of them.